`controls` is a field of `SecurityPostureRetrieveResponse`, the object that the Claude Compliance API returns for an organization's security posture. It is an array of objects holding the organization's controls, and it is never empty. Even so, a given control can have no entry in the array, for example when the control is about a feature that the organization cannot have. A missing control is therefore not a pass.